**Q: Looking over Zoom Team Chat's legal hold APIs, my impression is that the scopes are all admin ones. Correct? And which ones cover the matters themselves?**

That's correct. The Zoom plugin in Anthropic's knowledge-work-plugins repository includes a granular OAuth scopes reference mapping Zoom API endpoints to scopes, and it lists every Team Chat Legal Hold endpoint with an `:admin` scope only. No unsuffixed or `:master` form appears. For legal hold matters the scopes are:

- Add a matter: `team_chat:write:legal_hold_matter:admin`
- Update a matter: `team_chat:update:legal_hold_matter:admin`
- Delete matters: `team_chat:delete:legal_hold_matter:admin`
- List matters: `team_chat:read:list_legal_hold_matters:admin`

The add, update and delete scopes share the singular `legal_hold_matter`, while the list scope uses `list_legal_hold_matters`.